An engineer at a brokerage is adapting Claude's earnings write-ups to house style and needs to find which file governs page layouts and what format comes out. In the earnings-analysis skill in Anthropic's anthropics/financial-services repository, Step 13 of the workflow tells Claude to use the DOCX skill to create an earnings update report of 8-12 pages. The workflow itself lists only the key steps. The complete page-by-page templates and formatting requirements live in a separate file, `report-structure.md`, which the workflow links to. The engineer therefore has two places to read: `workflow.md` for the sequence of steps, including Step 13 within Phase 4 (Report Creation), and `report-structure.md` for what each page should look like. The output to expect is a DOCX file within the 8-12 page range.